`POST /v1/files` and `GET /v1/files` are the endpoints of the Files API, which is included in the Claude API. The Files API handles uploading and managing files, and its purpose is use across multiple API calls: a file that has been uploaded can serve more than one call.

```http
POST /v1/files
GET /v1/files
```

Both requests share the `/v1/files` path under the base URL `https://api.anthropic.com`.